**Why a skill's `!` commands and `@` files may not take effect in Claude Code**

If a skill's body contains a `!` command that doesn't run on your machine, or an `@` file reference that isn't expanded, check where the skill came from. Since version 2.1.228 on August 11, 2026, Claude Code has withheld both behaviors from one class of skill. That class also can't shadow a local command or an MCP prompt, and its descriptions are sanitized and carry a label. The class is skills synced from claude.ai.